A developer at a sportswear brand types a secret shoe codename into a search box to find a project. A teammate asks whether that word is protected by the brand's own encryption key.

It might not be. On Claude Enterprise with a customer-managed encryption key (CMEK), some searches put the typed terms in the request URL, and those terms might be logged outside the customer's key. Examples include boxes that look up projects, artifacts or members by name, on the web and in the apps, and chat search in Claude for iOS earlier than 1.260916 and Claude for Android earlier than 1.261123. Updating those apps keeps chat search terms out of the URL. The team can avoid typing the codename into name lookups.

Preserved records are another exception under Anthropic's key: Anthropic can preserve specific records in three narrow cases.